**Interleaved thinking and ZDR: fully eligible, no caveats?**

Eligible, with one caveat. Interleaved thinking, the reasoning that Claude does after a tool returns and before its next call or answer, qualifies for zero data retention (ZDR). The endpoint that this status applies to is `/v1/messages`. The caveat is that restrictions apply to Covered Models, so you can't read the eligibility as unconditional across every model that supports the feature. Confirm whether the model you plan to call is a Covered Model before you count on ZDR for it.